**Q: After swapping only the model from Claude Sonnet 5 to Claude Sonnet 5.5, our turn lengths changed. Same prompts, same effort value. What happened?**

The effort levels were recalibrated for Claude Sonnet 5.5. A given level doesn't produce the amount of thinking that the level of the same name produced on Claude Sonnet 5, so turns can come out longer or shorter than before. Effort is the main control over how much the model thinks, and therefore over quality, latency, and cost, which makes an inherited value a poor guide. Drop the setting you tuned on Claude Sonnet 5 and run a fresh sweep: try the effort levels against your own evals and choose from those results.